**We have EKS in one environment, a niche Kubernetes distro in another, and SPIRE on a third. Is Claude Workload Identity Federation set up differently in each?**

What changes is the issuer. The underlying mechanism, a projected service account token given to the pod, is native to Kubernetes itself, and every distribution uses it.

On managed services (AWS EKS, Google Cloud GKE, Azure AKS), you register the provider-managed issuer URL, and each of those providers has its own setup guide for finding it. For any other distribution, or a managed provider outside that list, follow the self-managed Kubernetes setup and use the issuer URL your cluster reports.

The SPIRE cluster is the exception. There the SPIRE OIDC Discovery Provider is the issuer rather than the cluster API server, so use the Workload Identity Federation with SPIFFE setup.